The assistant message in a Messages API tool loop carries Claude's previous response in full. With interleaved thinking, where a model such as Claude Opus 5.6 reasons between tool calls, that response may contain thinking blocks, and they stay in place when the application returns the next tool result. The Python entry below shows a response that held a single `tool_use` block; any thinking blocks Claude returned would also be in `content`.

```python
# Send it back whole, with any thinking blocks.
{
    "role": "assistant",
    "content": [
        {
            "type": "tool_use",
            "id": "toolu_01D7FLrfh4GYq7yT1ULFeyMV",
            "name": "get_record",
            "input": {"id": "MUG-7"},
        }
    ],
}
```